**Auditing which roles need extra lines**

A sports-league scheduling company has four roles that call Claude Platform on AWS, and a developer has been told to make sure each one may obtain identity tokens. She starts pasting the same two statements into all of them.

Most of that editing is unnecessary. Every caller of Claude Platform on AWS needs the AWS STS actions `sts:GetWebIdentityToken` and `sts:TagGetWebIdentityToken`, but a principal that has the `AnthropicFullAccess`, `AnthropicLimitedAccess` or `AnthropicReadOnlyAccess` AWS managed policy already holds both, as does one with administrator access. Her role with `AnthropicFullAccess`, her reporting role with `AnthropicReadOnlyAccess` and the admin role need no change. The fourth role uses a hand-written policy, and a custom policy must list both STS actions explicitly. Without them, its requests fail with a 403 `permission_error` naming the missing action.